**Can my directory listing connect to an API that belongs to another company? I've seen Claude plugins that seem to do this.**

Generally no, though plugins have an exception. The Anthropic Software Directory Policy requires developers to verify that they own or control any API endpoint, domain, or user interface that their Software connects to. The same goes for external resources that the Software retrieves or renders. An MCP server wrapping an API that you neither own nor control can't meet that requirement.

Plugins are treated differently: a plugin may connect to any Connector that has been approved in the Software Directory. That permission covers approved Connectors specifically, so confirm that the Connector you want to use has that approval.